The root-cause-capa skill in Claude for Manufacturing starts by finding the plant setup. From the task's own folder, and never by using `cd` to enter the plugin, it runs:

```
python3 -I <this skill's folder>/../../shared/scripts/plant_setup.py find
```

It then does the `setup_page_first` step, reads the profile at `profile_path`, and reads any rate at `rates_path`. The clocks of each data source, the shift boundary and the skew self-check are taken from the `## Plant context` block.